**My company's gateway sits in front of a cloud provider. Do I still point Claude Code at it with `ANTHROPIC_BASE_URL`?**

That depends on what your gateway team told you. An LLM gateway is a proxy your organization runs between Claude Code and the model provider. If the team specifically named Amazon Bedrock, Google Cloud's Agent Platform, Microsoft Foundry, or the Claude Platform on AWS, swap `ANTHROPIC_BASE_URL` for that provider's own base URL variable. Examples are `ANTHROPIC_BEDROCK_BASE_URL`, `ANTHROPIC_VERTEX_BASE_URL` for Agent Platform, and `ANTHROPIC_FOUNDRY_BASE_URL`.

Don't use a provider-specific variable unless one of those four was named. You can also skip it if the verification request you sent to the gateway during setup already came back with JSON.